Last week's review test and this week's gave different scores, and Marcus, a platform engineer, can't say whether his new rule caused it. Between the two runs his tooling updated itself, he switched models, and a teammate added cases.

When tuning `REVIEW.md` (the review rules file) with Claude Code's `/eval-builder` command, runs need to stay comparable. Marcus should disable Claude Code auto-updates, keep the same model, and keep the same test set, which is the saved list of past pull requests that `/code-review` is run on.

For code review evals, the session model has to be one other than Claude Opus 5, such as Claude Opus 5.5. `/eval-builder` is in public beta and needs a Claude subscription and v2.1.346 or later. Telemetry must stay on, because `DISABLE_TELEMETRY` and `CLAUDE_CODE_DISABLE_NONESSENTIAL_TRAFFIC` turn the command off.